A spreadsheet analysis service works until its developer asks Claude to run code on uploaded files. Those requests, sent to a Claude Opus 5.5 deployment on Azure, come back as `400 Bad Request`.

The cause is the hosting option. Claude in Microsoft Foundry deployments run either hosted on Azure or hosted on Anthropic, and four features work only in the second: code execution, Agent Skills, programmatic tool calling, and the Files API. A deployment hosted on Azure rejects requests that use them with a `400` on purpose.

Claude Opus 5.5 is offered both ways, so the developer can create a new deployment hosted on Anthropic, pass its name in `model`, and delete the old one after traffic moves. Claude Code copes with the same limit by itself: it recognizes deployments hosted on Azure and adjusts its feature set automatically.